**Acting on only some emails in a listener**

To make an event-driven listener in the email-agent demo (Anthropic's claude-agent-sdk-demos repository) ignore irrelevant mail, write the condition as ordinary TypeScript at the top of its handler function and exit early:

```typescript
if (!email.from.includes("example@email.com")) return;
```

Emails that pass the check continue to the code below it, where calls on the `context` object, such as `context.notify`, make things happen. The check has to live in the handler because `ListenerConfig`, the type of the exported `config`, offers nowhere to declare a filter.